**Reference: Tools in the Vibe.co Connection for Claude**

Vibe.co, a self-serve streaming TV ad platform offering 500+ premium channels, appears on the Claude marketplace (claude.com/marketplace/plugins/vibe-co) with the line "Plan, launch and measure TV ads wherever you use Claude." Its listing names 24 tools, grouped here by subject.

**Campaigns, strategies and advertisers (eight tools).** Four tools concern campaigns, two concern strategies and two concern advertisers.

```
create_or_update_campaign
publish_campaign
list_campaigns
get_campaign_details
list_strategies
get_strategy_details
list_advertisers
get_advertiser_details
```

**Audiences (six tools).** All six are listing tools, and each name follows the same pattern with a different audience type in the middle.

```
list_crm_audiences
list_company_list_audiences
list_firmographic_audiences
list_lookalike_audiences
list_url_matching_audiences
list_public_audiences
```

**Creatives (four tools).** Two names refer to uploading, one to listing and one to details.

```
prepare_creative_upload
upload_creative
list_creatives
get_creative_details
```

**Remaining tools (six tools).** The names in this group refer to metrics, the activity log, business rules, TV inventory, locations and the help center.

```
query_metrics
get_activity_log
get_business_rules
list_tv_inventory
search_locations
search_help_center
```

Most of the names begin with `list_` or `get_`: eleven start with the first prefix and six with the second. Campaigns, strategies, advertisers and creatives each have a matching pair, one tool to list them and one to get details, as with `list_campaigns` and `get_campaign_details`. Publishing has its own tool, `publish_campaign`, which is separate from `create_or_update_campaign`. Two tools begin with `search_`, one for locations and one for the help center.